`{"type": "ephemeral"}` is the value that `cache_control` takes in Claude API prompt caching, and its optional `ttl` key decides both how long the entry lasts and what writing it costs. Without `ttl`, the entry gets the default time to live (TTL) of 5 minutes, and the write is billed at 1.25× the base input price. Adding `"ttl": "1h"` extends the lifetime to 1 hour and raises the write charge to 2×.

```json
"cache_control": {"type": "ephemeral"}              // 5 minutes, write at 1.25x
"cache_control": {"type": "ephemeral", "ttl": "1h"} // 1 hour, write at 2x
```